# Design note: whose name appears on Claude Tag's actions

Claude Tag, Claude working in Slack, uses a service-account identity in channels instead of acting as the person who asked. This note covers how that identity shows up, with particular attention to GitHub.

**Channel sessions.** Each system records Claude under its own account:

- Slack messages come from the Claude app.
- GitHub commits and pull requests show the Claude GitHub App, and each pull request links back to the Slack thread it came from.
- Any other connected service logs the action in its audit log under the service account an admin provisioned.

**One-to-one direct messages (DMs).** For a user who has connected a Claude account, the session runs on that user's claude.ai account with their personal connectors and credentials. Work done there is attributed to the user and is limited to what the user's accounts can reach.

**The pull request exception.** A pull request opened from a DM is still authored by the Claude GitHub App. A repository's history therefore shows the same author whether the request began in a channel or a DM. Authorship and access remain separate matters: a DM session can work only with the repositories connected on that user's own account, even though the app's name appears on the pull request.

**GitHub's network path.** In an Anthropic-hosted environment, GitHub traffic also has its own route. Agent Proxy, the network boundary around the session sandbox, checks other requests against three allow layers (credential rules, allowed domains and environment network access). Git operations and GitHub API requests bypass those layers and use a separate GitHub proxy.